# Troubleshooting: an `ant` session loop misses events or exits early

These entries apply to shell scripts that follow a Managed Agents session with the Anthropic CLI command `ant beta:sessions:events stream`.

**The first events never appear.** Check the order of commands. The stream does not replay what happened before it opened, so it has to be running before `ant beta:sessions:events send` delivers the opening message.

**The order is right, and early events are still lost.** The message probably went out before the connection was ready. `ant` gives no output on connecting, so the script cannot tell when that has happened. Put `sleep 1` between the command that opens the stream and the command that sends.

**The loop ended while the task was unfinished.** A loop with the following branch exits on termination or on the very first idle event:

```sh
session.status_idle|session.status_terminated) break ;;
```

Idle does not always mean done. A session also goes idle when it is waiting on you, which shows as `stop_reason.type: requires_action`. A tool call paused for approval is one example. Attach a terminal to the session and answer the call there:

```sh
ant beta:sessions connect "$SID"
```

The input line then shows **Allow tool call?** with options to allow or deny.

**The script quits at the first error.** See whether the `session.error` branch contains `break` or `exit`. A session may retry after such an event, so the branch should only report it. When the stream's `--transform` maps `error.message` to a field named `err`, this is enough:

```sh
session.error) printf '\n[Error: %s]\n' "$(jq -r '.err // "unknown"' <<<"$event")" ;;
```